**Incident retrospective (illustrative): a nightly Ruby tagging job that kept missing its five-second limit**

*What ran.* A job used the Anthropic Ruby SDK to tag product listings. It started 300 threads that shared one `Anthropic::Client`, and every call set `request_options: {timeout: 5}`. Midway through the run, the job also forked a child process to write a report.

*What was seen.* Many calls raised `Anthropic::Errors::APITimeoutError`.

*Finding 1: sharing the client was correct.* Instances of `Anthropic::Client` are threadsafe. Each instance owns an HTTP connection pool, 99 connections by default, and the recommendation for most settings is a single client for each application.

*Finding 2: waiting used up the timeout.* Once every available connection in the pool is checked out, further requests wait until one becomes available. That queue time counts toward the request timeout, so a call could spend part of its five seconds before it held a connection.

*Finding 3: the fork came at an unsafe moment.* The client is fork-safe only while it has no HTTP requests in flight, and tagging calls were still running when the child process started.

*Finding 4: an assumption about locking was wrong.* The team had treated every SDK object as safe to modify from several threads. Classes other than the client have no locks protecting their underlying data structure unless otherwise specified.

*Actions.*
1. Reduce the thread count so that concurrent calls stay within the pool of 99.
2. Fork the report process only after all calls have returned.
3. Stop modifying SDK objects other than the client across threads.
4. Register an OpenTelemetry tracer provider. With one registered, the SDK emits a span (a trace record) for each request that it sends.